**enroll_in_sequence for sequences, cadences and flows**

In the Common Room plugin's contact-actions skill, enroll_in_sequence is the action that puts contacts into a sequence, cadence or flow. The listed tools are Outreach, Salesloft, HubSpot, Gong, Apollo, Groove, Nooks, Smartlead and Zoom Engage. Used this way, the action does send messages, both immediately and later on the sequence's own schedule.